Different teaching styles call for a different mix of practice questions. A student facing a fact-heavy Socratic professor in the "Paper Chase style" gets more weight on Facts and Holding, one facing a policy-heavy professor gets more Policy/Theory, and one whose professor favors hypotheticals gets more Application/Hypo. The information about each professor comes from the student's CLAUDE.md notes. This weighting is done by cold-call-prep, a skill in the Law Student plugin in Anthropic's GitHub repository anthropics/claude-for-legal.